A code review bot built on the Claude API still opens files one at a time more often than its author would like, and each read costs another request.

The author wants more parallel tool use, meaning several tool calls in one response. For Claude 4 and later models, when the default isn't sufficient, this stronger system prompt is recommended:

```text
<use_parallel_tool_calls>
For maximum efficiency, whenever you perform multiple independent operations, invoke all relevant tools simultaneously rather than sequentially. Prioritize calling tools in parallel whenever possible. For example, when reading 3 files, run 3 tool calls in parallel to read all 3 files into context at the same time. When running multiple read-only commands like `ls` or `list_dir`, always run all of the commands in parallel. Err on the side of maximizing parallel tool calls rather than running too many tools sequentially.
</use_parallel_tool_calls>
```

It suits the bot because it spells out concrete cases: multiple file reads and read-only commands.